**Q: I've built local MCP servers before and I'm planning a new integration. Which kinds of projects call for hosting it on the internet instead?**

Three cases suit a remote MCP (Model Context Protocol) server, meaning one hosted on the internet rather than on the user's machine:

- web-based AI applications
- integrations that emphasize ease of use
- services that require server-side processing or authentication

The reason is accessibility. Local servers have to be installed and configured on each device, while a remote server is available from any MCP client with an internet connection. If your integration fits one of these descriptions, build it as a remote server, and Claude users can connect to it through a Custom Connector.